**Non-temporal binding types in the Snowflake SQL API v2**

Five binding types cover values other than dates and times, as listed in the snowflake-api skill reference in Anthropic's claude-tag-plugins repository. A binding is a `{type, value}` pair that fills a `?` placeholder in the SQL.

- `FIXED` (INTEGER/NUMBER) takes a decimal string.
- `REAL` (FLOAT) takes a decimal string.
- `TEXT` (VARCHAR) takes a raw string.
- `BINARY` (BINARY) takes a hex-encoded string.
- `BOOLEAN` (BOOLEAN) takes `"true"` or `"false"`.

For array bindings, used in a batched `INSERT ... VALUES (?)`, `"value"` is set to a JSON array of strings.

```json
"bindings": { "1": {"type": "TEXT", "value": ["foo", "bar"]} }
```